# Architecture of the copilot-kit-ag-ui Finance Assistant

The copilot-kit-ag-ui quickstart, at `managed-agents/copilot-kit-ag-ui` in the anthropics/claude-quickstarts GitHub repository, is a finance assistant chat app. It wires a Claude Managed Agent to CopilotKit's self-hosted runtime over AG-UI, the protocol whose events the server relays to the browser.

The app has three tiers. A browser app built with Vite and React talks to an Express server. The server sends `user.message` events to a Managed Agents session, receives an SSE stream with live previews in return, and passes AG-UI events on to the browser.

On Anthropic's side there is one agent, `financial-assistant`, on `claude-fable-5`. It has the built-in toolset (bash, files, web search), so that it can pull current rates and run real calculations in its own workspace. Anthropic hosts both the agent loop and the container. Sessions keep the conversation state server-side, which means that each run sends only the newest user message.

The translation between Managed Agents and AG-UI is done entirely by an upstream adapter, the npm package `@ag-ui/claude-managed-agents`, and the quickstart has no bridge code of its own. The adapter maps one AG-UI thread to each managed session, produces live text previews through event delta streaming, reports tool activity as `TOOL_CALL_*` events and thinking as `REASONING_*` events, interrupts on disconnect, and applies a per-turn time cap.

CopilotKit supplies the interface. The adapter's `ManagedAgentsAgent` class is a plain AG-UI `AbstractAgent`, registered in a self-hosted `CopilotSseRuntime`. The frontend renders it with the stock `CopilotChat` component inside `CopilotKitProvider`, with no custom chat code. The whole integration sits in `server/src/index.ts`, which runs on Express, takes its CORS settings from `ALLOWED_ORIGINS`, and serves `web/dist` statically when the frontend has been built.